**Decision guide: what the payroll-prep run sheet says when data is missing**

The payroll-prep skill in Anthropic's Small Business plugin prepares a run sheet, the summary an owner reviews before approving a payroll run. The skill prescribes a response for each of these gaps.

**A shift has unknown hours.** This happens, for example, when someone clocked in and never clocked out. Claude is told to state what that person's gross pay leaves out, as in "Gross above excludes that shift." Otherwise the figure looks final and the owner signs off on an incomplete check.

**No payroll provider is connected.** The employer taxes line carries the words "not available — no payroll provider connected", and the total is labeled gross wages only. Where Gusto or QuickBooks Payroll is connected, the skill says either one supplies the tax figure, and the sheet names the one that did.

**Payroll moved more than 10% and the cause is unclear.** A move of that size from the prior period normally gets one sentence naming its driver. When the data does not identify one, Claude is instructed to say so and to offer no theory.

**No cash data is available.** With cash data, the cash line gives the account balance, the amount and date of the run and, in the skill's example, another queued payment run and what would remain. Without it, the sample wording is:

> I do not have a current balance. This run needs USD 10,652 in the account by the 20th.

**No payroll connector is present for entering the run.** The skill produces a manual-entry sheet. It holds the same data, arranged in the order the owner's provider asks for it, so keying it in is transcription rather than translation.